**`grep` finds nothing in my `ant` debug output, yet I can see the headers on screen**

*This is driving me a little nuts. I run `ant --debug beta:agents list | grep Anthropic-Version`, the whole trace scrolls past unfiltered, and grep matches nothing.*

The `ant` CLI, Anthropic's command-line tool for the Claude API, writes its `--debug` HTTP trace to stderr rather than standard output. A plain shell pipe carries only standard output, so the trace skips `grep` and lands directly on your terminal. Send stderr into the pipe first:

```bash
ant --debug beta:agents list 2>&1 | grep Anthropic-Version
```

Any other tool that you want to read the request and response needs to be given the stderr stream as well. API keys in the trace are redacted.